**How an LLM judge graded RAG answers in the Claude Cookbook**

Retrieval Augmented Generation (RAG) lets Claude answer questions from a knowledge base. The Claude Cookbook's RAG guide, published July 2, 2024, measures such a pipeline end to end with a second model acting as judge. In its recorded run, Claude 3 Haiku wrote the answers and Claude 3.5 Sonnet graded them, so current models will produce different absolute scores.

For each question, the judge compares a Generated Answer with a reference called the Correct Answer. The verdict has a fixed shape, with the reasoning placed before the boolean:

```xml
<content>
<explanation>...</explanation>
<is_correct>true</is_correct>
</content>
```

A failed answer carries `<is_correct>false</is_correct>` instead.

Claude 3.5 Sonnet graded substance and ignored wording. An answer passed despite rephrasing, reordering or added detail, provided that it kept every critical piece of the reference and contradicted nothing. One question asked about streamed content block deltas in the Claude API. The reference named two types: text deltas, which hold text updates, and input JSON deltas, which hold partial JSON strings for tool use inputs. The generated answer added a note on accumulating the JSON and still passed.

Two patterns led to failure. The first was omission, such as naming two of three regions. The second was describing real capabilities that the reference did not name. Asked what enables interactive systems and personalized experiences, the reference listed question answering and text analysis, including understanding sentiment and preferences. The generated answer discussed text and code generation and tool use. The judge accepted these as valid Claude capabilities and still marked the answer incorrect.